Do you need new workers when switching from the hosted Claude Managed Agents service to your own server? Not if you already operate self-hosted sandboxes with the hosted service. The workers behind them, the processes that poll for work, can be reused, but they must be reconfigured so that they point at the self-hosted Claude Managed Agents server, which relies on workers of its own.